**What comes back when an RBAC Role is retrieved**

When a Claude Enterprise organization asks the Claude API for one RBAC (role-based access control) Role by ID, it calls an endpoint grouped with the beta organization endpoints in the Claude API reference. That endpoint is Get RBAC Role, reached at `GET /v1/organizations/rbac_roles/{rbac_role_id}`, and it is unavailable outside Claude Enterprise. A successful call yields one object describing the role, and the type of that object is `BetaRBACRole`.